**Where `cache_control` goes decides the kind of prompt caching**

The position of `cache_control` in a Claude API request separates two styles of prompt caching, the reuse of a recent request's prompt prefix. Set once at the top level, the field produces a breakpoint that moves forward as the conversation grows, and this style is called automatic caching. Set on particular content blocks, the field marks precisely the material that the application wants cached. Claude Platform's name for that per-block style is explicit cache breakpoints.